**Tool search tool: built-in or custom**

Although the tool search tool on Claude Platform runs as a server-side tool operated by Anthropic, it is one of two routes to loading tools on demand. The second route is a custom tool search that the developer implements client-side, in the application itself. The built-in tool comes in regex and BM25 variants, available on Claude 4.5 and later models.